A freelance developer set up Claude on a client's repository, and one workflow run isn't behaving as she expects. She has been adding her own print steps around the Claude step to get clues, but she wants more detail from Claude Code itself.

The Claude Code GitHub Action, which runs Claude Code inside GitHub Actions workflows, can supply it. Claude Code's `--debug` argument enables debug output, and the action passes it along through `claude_args`, the input that accepts any Claude Code CLI argument:

```yaml
- uses: anthropics/claude-code-action@v1
  with:
    claude_args: "--debug"
```

If the step already has a `claude_args` line, she adds the flag to the existing string, as in `claude_args: "--max-turns 5 --debug"`.